**Q: When I respond to a review case, what are the options for the overall outcome? And will Anthropic reject the call if my overall outcome disagrees with what I said about individual messages?**

The `determination` body parameter of the Claude API's beta Respond to Review Case endpoint (`POST /v1/compliance/review/cases/{case_id}/respond`) is your conclusion on the compliance review case as a whole. It accepts two values:

- `"violation"`: the messages violated a policy.
- `"no_violation"`: the messages violated no policy.

Anthropic doesn't check `determination` against `verdicts`, the optional array of conclusions on individual messages. Consistency between the two is therefore something to confirm yourself before sending, since the response closes the case and it can't be reopened.